Two configuration needs were addressed in Claude Code version 2.1.80. For users who want plugin entries written directly inside settings.json, the release introduced a marketplace source written as `source: 'settings'`. For authors who want a skill or slash command to run at its own model effort level whenever it is invoked, overriding the current level, the release began supporting an `effort` key in frontmatter.